Inside the `requests:` list given to `$client->messages->batches->create()`, each element of a Claude PHP SDK message batch has two parts. Under `customID` goes an ID that the caller picks, for instance `'req-1'`. Under `params` goes an array describing the Claude API message request, with keys such as `model`, `maxTokens` and `messages`.

```php
$request = [
    'customID' => 'req-1',
    'params' => ['model' => 'claude-opus-5-6', 'maxTokens' => 1024, 'messages' => [...]],
];
```

The ID key may also be written `custom_id`; `customId` leaves the request without a `custom_id`.